**Workspace scope of Enterprise Frontier Safeguards on Claude Platform**

Enterprise Frontier Safeguards (EFS) is a beta offering that gives eligible organizations Zero Data Retention (ZDR) when they use Claude's most capable models, such as Claude Fable 5.2. Anthropic doesn't retain prompts and responses under EFS. Sealed Safety Data, meaning prompts, responses and model reasoning encrypted in Anthropic's format, is written to storage that the customer owns.

On Claude Platform, the unit that EFS attaches to is the workspace. After EFS has taken effect for a workspace, every request to every model in that workspace falls under it. The rule has no carve-out by model: a request to a model that has no data retention requirement is handled under EFS just like a request to one of the most capable models.

It follows that the workspace a request lands in decides whether EFS governs it. Claude Platform picks the workspace from what the caller sends, which is either a Developer API key or a workspace ID. An application that sends the key of an EFS workspace has its request treated under EFS, whichever model it names.

Organizations that want EFS on part of their traffic therefore divide that traffic among separate workspaces. One workspace is configured for EFS and receives the requests that should be covered, while the remaining requests go to a different workspace.

Whole-workspace scope concerns requests to the Messages API. EFS does not cover data that platform features store for their own use, such as Files API uploads, Batch API results, code execution containers and Claude Managed Agents sessions.